Mei, a freelance travel writer, has a home-made rule: she double-checks every sentence that an AI produces, whether it is a synonym suggestion or a ferry timetable. The rule eats her afternoons. She suspects that some answers deserve less checking and others deserve more, but she doesn't know how to decide.

Claude Academy's tutorial "Can you trust what AI tells you?" addresses that decision. The 5-minute video shows viewers how to set their own level of scrutiny for AI answers, meaning how closely they examine an answer before relying on it. The level is the viewer's to set, and the tutorial describes trust in AI as a dial to be turned. Mei can watch it at https://academy.claude.com/tutorials/can-you-trust-what-ai-tells-you and then revisit her check-everything rule.